A tier is a rating given to the cause of an edit that breaks preserved thinking on the Claude API, for models such as Claude Fable 5.2. A re-rendered system prompt is tier 1 and rolling truncation is tier 3, whichever conversation they occur in. Because the tier describes the cause and not a single conversation, fixes are ranked by tier first. The amount of reasoning lost orders the causes that share a tier.